**Finding evidence that a mod was skipped or refused**

When a Claude Code mod's code has an error that stops it from loading, when one of its hooks gets skipped, or when a different mod refuses it, there is a trace to search for. Look for one line containing your mod's name. It isn't always in the same place: the session type decides whether Claude Code puts it in the transcript, in the debug log, or on stderr, so identify how the session was started before searching.